A workload that passes the Anthropic SDK a token provider keeps its Idira Secure Workload Access JWT-SVID (the identity token for Workload Identity Federation) in memory, so checking `iss`, `sub`, `aud` and `exp - iat` means fetching a token. With `SPIFFE_ENDPOINT_SOCKET` set, request one for the Anthropic audience, add `=` padding to its payload segment, and base64url-decode it. This Python code does so with py-spiffe:

```python
import base64, json
from spiffe import JwtSource

with JwtSource() as source:
    svid = source.fetch_svid(audience={"https://api.anthropic.com"})
payload = svid.token.split(".")[1]
claims = json.loads(base64.urlsafe_b64decode(payload + "=" * (-len(payload) % 4)))
print(claims["iss"], claims["sub"], claims["aud"], claims["exp"] - claims["iat"])
```